**Declaring that one Claude Code plugin needs another**

When a Claude Code plugin only works if other plugins are enabled, its entry in the marketplace file, `marketplace.json`, can list them. A required plugin is written as a plain `"name"` string, as a `"name@marketplace"` string that includes the marketplace, or as an object. These items go in the entry's `dependencies` array. Here a plugin declares that `base-tools` has to be enabled:

```json
"dependencies": ["base-tools"]
```